**Do I need a beta value to set policy attestations on a user profile from PHP, and how do I take one back?**

You do need one. As of version 1.18.0 (2026-12-07) of the Anthropic PHP SDK (anthropic-sdk-php), reading or writing `policy_attestations` on beta user profiles required passing the beta value `platform-efs-attestation-2026-11-05`. The resource stopped sending a beta value by default in that release, so you pass it yourself. Each value within `policy_attestations` was an object, and setting a value to null withdrew that attestation. The eligibility list methods (list, retrieve and download) were the exception: they sent `platform-efs-attestation-2026-11-05` on their own, so those calls needed nothing extra from you.